**Q: My plan is to burn my Max plan's monthly API credits on Claude Code sessions in the terminal, and maybe on our Bedrock workload. That works, yes?**

Neither one is covered. The monthly API credits for Max, Ultra, and Team plans don't apply to:

- Interactive Claude Code in the terminal, IDE, desktop, or web
- Extra usage in Claude, Claude Code, or Claude Cowork
- Claude on Amazon Bedrock, Google Cloud Vertex AI, or Microsoft Foundry
- Claude usage in third-party apps that's billed through linked billing

The credits are for building your own apps and agents on the Claude Platform, for example with the Claude API, Claude Managed Agents, or the Claude Agent SDK.